Claude Code builds features and fixes bugs from ordinary descriptions. For a feature, you say in plain language what you want; Claude Code then plans an approach, writes the code across multiple files, and verifies that the result works. For a bug, the input is either a pasted error message or a description of the symptom. Claude Code follows the problem through your codebase, identifies its root cause, and implements a fix.